**The probe's per-conversation summary and cause scores**

The per-conversation summary comes from the replay probe, which resends test conversations to the Claude API to see where preserved thinking breaks (on models such as Claude Fable 5.2, editing sent history invalidates later `thinking` blocks). Two values in each summary feed the score of a cause: the pattern carried by the conversation's first-break diagnosis, and `distinct_dropped_blocks`. To score a pattern, select the conversations whose first break was diagnosed with it and total their `distinct_dropped_blocks`. Causes are then worked from the highest total downward.